**The MCP Inspector version 1 dashboard before connecting**

The version 1 dashboard of the MCP Inspector, the Python MCP SDK's browser-based tool for testing Model Context Protocol (MCP) servers, shows four things before a connection is made: the transport type, the command, a "Connect" button and the status "Disconnected". In the Claude Academy example, the transport type is STDIO and the command is `uv`. The `mcp dev` command now starts version 2, where a switch on the server's card replaces "Connect".